**Identifying the MCP tool, skill or subagent behind a Claude Code tool call**

Knowing which MCP server and tool ran, which skill was invoked, or which subagent type was launched takes more than the tool name. With `OTEL_LOG_TOOL_DETAILS=1`, Claude Code reports `mcp_server_name` and `mcp_tool_name` for MCP tools, `skill_name` for the Skill tool, and `subagent_type` for the Agent tool or the legacy Task tool. Claude Desktop's in-process servers report the MCP name pair without the flag, in sessions Claude Desktop owns. All of these keys live inside one JSON string, the `tool_parameters` attribute of the `claude_code.tool_result` OpenTelemetry event.